**Q: Surely zero data retention is the stricter option, so wouldn't Legacy ZDR be the pick over HIPAA readiness for PHI sent to Claude through Microsoft Foundry?**

For protected health information (PHI), the arrangement to use is HIPAA readiness. Legacy zero data retention (Legacy ZDR) isn't the one designated for PHI, and you don't need to add it on top of HIPAA readiness.

To qualify on Claude in Microsoft Foundry, you need a Business Associate Agreement (BAA) with Anthropic, the HIPAA configuration enabled on the Azure subscription, and, for deployments hosted on Azure, a BAA with Microsoft.

HIPAA readiness does have exclusions. Claude Code through Foundry is one of them, so keep PHI out of those sessions. Check Anthropic's list of what HIPAA readiness does not cover before any PHI goes out.